To save a round trip with the Claude API's browser use tool, your application can add its own view of the page to a tool result, for example a new screenshot or the accessibility tree. Place it as an additional content block on the final result of the turn, skipping back past tab-management calls such as `new_tab` or `switch_tab`, whose results hold only a `browser_state` block. Screenshots on every result are unnecessary. Claude on supported models, including `claude-sonnet-5-5`, usually ends a multi-call turn by requesting a look itself through `screenshot`, `read_page` or `get_page_text`, which are known as observation calls.